**Where should the cache breakpoint go relative to a system instruction I add halfway through a session?**

Put the breakpoint before it. In the Claude Messages API, attach `cache_control` to the last block that is identical from request to request. That could be the end of the top-level `system` field, the end of your tool definitions, or a stable spot in the message history. Then append the mid-conversation system message (a `role: "system"` entry in `messages`) after that point:

```json
[
  {
    "role": "user",
    "content": [
      { "type": "text", "text": "Fix the failing test.",
        "cache_control": { "type": "ephemeral" } }
    ]
  },
  { "role": "system", "content": "Keep replies short from now on." }
]
```

The new message falls outside the cached prefix, so the prefix hash is unchanged and the request still gets a cache hit.